**Where to continue a threaded Claude API conversation that was declined**

When a request in a threaded Claude API conversation is refused, the next step is a fresh thread rather than more turns in the old one. A declined summary is treated as an exception to that practice. Applications that manage message threads themselves have to watch for `stop_reason: "refusal"` and begin the replacement thread in their own code. Those that would rather not can use the SDK's thread helper, which starts the new thread for them.